**`notifications/tasks/created` in SEP-1686**

`notifications/tasks/created` was the notification that a task-supporting server sent in the design of SEP-1686, a Model Context Protocol (MCP) proposal created 2025-10-20. Its arrival allowed the client to begin polling for the task's results. A server without task support never sent it, and in that case the client relied on the response to its original request. This description reflects the proposal as accepted, which is now a historical record; authoritative requirements are in the current MCP specification.